**Q: I assumed the orchestrator in a Claude Code self-hosted environment checks a signature before passing `CLAUDE_RUNNER_ACCOUNT_ID` to my `spawn-runner` hook. Does it? If not, why trust the value?**

It doesn't check one. The orchestrator reads the creator identity, including `CLAUDE_RUNNER_ACCOUNT_ID` and `CLAUDE_RUNNER_ACCOUNT_EMAIL`, from the work order, which is the signed single-use token that authorizes spawning one runner. The orchestrator takes those claims without verifying the work order's signature itself.

Trust comes from the channel instead. The work order arrives over the orchestrator's connection to Anthropic, and the environment secret authenticates that connection. For a downstream service that needs independent cryptographic proof, use `CLAUDE_CODE_SESSION_ACCESS_TOKEN`. Self-hosted environments are in public beta on Team and Enterprise plans.